`sshConfigs`, `sshHostCommands` and `sshHostAllowlist` are the Claude Code settings for SSH in the Desktop app. `sshConfigs` adds SSH connections to the Desktop environment selector. `sshHostCommands` adds entries to the same selector for connections whose host comes from a command. Both go in user settings (`~/.claude/settings.json`) or in managed settings, which an organization deploys. `sshHostAllowlist` has a different job and a narrower scope: it limits which hosts Desktop SSH sessions can reach, and it is set only in managed settings.